**Active app sign-in limit in Claude for Government**

The active app sign-in limit caps how many sign-ins to the Claude apps a Claude for Government member can hold at once. Release 2026.09.04.1 changed it from 3 sign-ins shared across all the Claude apps to 6 sign-ins in each app. The same release changed which sign-in gives way: a new sign-in over the limit began signing out the one closest to expiring, where previously the oldest one was signed out.